**Q: Any house style for initiating-coverage reports?**

A: Five style rules appear in the quality checklist of the initiating-coverage skill, which belongs to the equity-research plugin in Anthropic's anthropics/financial-services repository. The first is to lead with numbers, and the checklist's own example is "Revenue grew 15% to $1.2B" rather than "Strong revenue". The second is to write "vs." rather than "versus". The third is to be direct and concise. The last two concern register: the initiation report keeps a professional institutional tone throughout and uses no informal language.